Stale prompt text usually takes the form of over-specific instruction that was added to make up for an older Claude model. Common examples are "verify twice," "be maximally thorough," a mandatory step-by-step procedure, and a hand-rolled reasoning scratchpad. After a migration such as Claude Opus 4.8 to Claude Opus 5, the newer model obeys such instructions to the letter. The result is extra tool rounds and extra writing, billed with no accuracy gain.